Pressing and keeping `Space` down in Claude Code, with voice dictation on, does not begin recording instantly. A couple of characters land in the input while the footer says `keep holding…`; they are cleared automatically as recording starts and the footer changes to `listening…`. The short delay exists because only rapid key-repeat events signal a held key, which is also why one quick press enters an ordinary space. Letting go ends the recording and finalizes the transcript. This push-to-talk behavior is hold mode, the default.